Yuki, a Claude Ship admin, has verified her settings twice: reviews are switched on, both test repositories are listed, and the Claude GitHub App can reach them. Still, her trial pull requests sit there with no review check.

The remaining question in setting up Code Review, Claude Code's reviewer for GitHub pull requests, is how each repository starts a review. Her first repository has automatic reviews, and she opened the trial as a draft. The step there is to mark the draft pull request ready for review. Her second repository is set to **Manual (@claude review)**, so the first review starts with a top-level comment from someone with write, maintain, or admin permission:

```
@claude review
```

A **Claude Code Review** check run titled **Code review queued...** or **Code review in progress...** shows the review is waiting to start or running.